Caching and streaming are already tested on a subtitle-checking agent that a film distributor runs through the Claude API, yet each episode still takes too long. A colleague suggests turning thinking off next.

By default, one group of levers comes before that step. Loop and output changes cover three things: input tokens (how much the model reads), the agent loop (the cycle of model calls and tool use), and output tokens (how much it writes). They are tested second, after request and display settings, and they change what the model sees or writes.

Thinking off belongs to the third group, the tradeoffs, alongside fast mode, effort, model choice and limits on the longest task. Those spend dollars, capability or answers to gain seconds. This order applies where nothing else sets one, and every change at every stage is checked on the distributor's eval, its test set of episodes.